**Worked Example: 400 Monthly Compensation Memos at a Law Firm**

Law firms are one of the customer groups of Athena Intelligence, alongside Fortune 500 enterprises, financial services organizations, healthcare systems and government agencies. The startup, headed by founder and CEO Brendon Geils, pairs an AI-native workspace with an autonomous agent for the repetitive, time-intensive side of knowledge work. One deployment in Anthropic's case study on Athena shows what such a task looks like before and after automation.

**The task.** A top-tier firm, identified as an AmLaw 100 law firm, has to produce and distribute 400 compensation memos every month.

**The earlier process.** The work involved Excel macros and individual PDFs. Files were dropped by hand into secure SharePoint folders, and a two-person verification check was applied. Each monthly cycle consumed 2–3 days.

**The process with Athena.** Claude now generates and distributes all 400 memos end-to-end. The job runs overnight with zero manual intervention.

**Why Athena relies on Claude for work of this kind.** Geils's comments concern Claude in general, not this firm or a particular model version. He noted that Claude explains its reasoning at every step, something critical for legal, audit and compliance work, and that it makes professional-grade decisions about incomplete information, conflicting data sources and when to ask for clarification. In his words, "Anthropic's commitment to responsible AI aligns with our regulated customers' requirements and builds confidence among compliance teams."

**The wider scale.** The memo job is one workflow among many. The case study reports 10,000+ autonomous workflows weekly across Athena's customer base, and more than 100,000 assets created or edited each month, in formats that include email, pptx, xlsx and docx.